Gainsight (Customer Communities), the Claude marketplace plugin that connects a Gainsight Customer Community to Claude, includes three search tools. Their names are `search_analytics`, `search_discussions` and `search_unified`, each starting with the prefix `search_`. This is the smallest group among the plugin's 13 listed tools, next to four `admin_` tools and six `analytics_` tools.